**Q: Someone rotated a webhook signing secret from a role I thought couldn't modify anything. We're on Claude Platform on AWS, and that role has wildcard denies for create, update, and delete. What did I miss?**

The action's verb is `Rotate`. `RotateWebhookSecret`, the IAM action behind `POST /v1/webhooks/{id}/regenerate_signing_secret`, isn't matched by `aws-external-anthropic:Create*`, `Update*`, or `Delete*`, so a policy denying those three patterns still permits secret rotation. Blocking every write route under `/v1/webhooks` requires denying four actions:

```text
aws-external-anthropic:CreateWebhook
aws-external-anthropic:UpdateWebhook
aws-external-anthropic:DeleteWebhook
aws-external-anthropic:RotateWebhookSecret
```

Your wildcards already catch the first three, so adding `RotateWebhookSecret` to the deny closes the gap.